A CA replacement in progress needs two kinds of entry in the fingerprint record that you build before removing a Claude Enterprise MCP tunnel install. Take the old certificate authority (CA) fingerprint from your records, and add any new fingerprint that the fingerprint command prints. The record must also include a CA that is still served after a return to the old CA, and a CA that is still served by an install that prints nothing.